An existing working directory and two environment variables are prerequisites for a Python worker that serves wrapped Model Context Protocol (MCP) tools in a Claude Managed Agents (beta) self-hosted sandbox. The directory, `/workspace` here, must be in place before startup. In this code, `mcp_session` is the open MCP session and `listed` holds its tool list.

```python
from anthropic.lib.tools.mcp import async_mcp_tool

environment_key = os.environ["ANTHROPIC_ENVIRONMENT_KEY"]
environment_id = os.environ["ANTHROPIC_ENVIRONMENT_ID"]
mcp_tools = [async_mcp_tool(tool, mcp_session) for tool in listed.tools]
async with AsyncAnthropic(auth_token=environment_key) as client:
    await EnvironmentWorker(
        client,
        environment_id=environment_id,
        environment_key=environment_key,
        workdir="/workspace",
        tools=lambda env: [*beta_agent_toolset_20260401(env), *mcp_tools],
    ).run()
```

The piece that runs everything is `EnvironmentWorker`.